**True or false: check what you know about CMEK on Claude Platform**

These statements concern a Claude Platform workspace with a customer-managed key (CMEK), an encryption key that lives in your own key management service (KMS): AWS KMS, Google Cloud KMS, or Azure Key Vault. Organizations can get CMEK through Enterprise Frontier Safeguards, a beta offering, among other routes.

**1. After rotating key material, an admin must reselect the key in the Claude Console.**
False. Rotation inside the same key requires nothing in the Console.

**2. An admin can point an existing workspace at a different key.**
False. Attaching a key is permanent. To use another key on Claude Platform, create a workspace with that key and shift traffic over to it.

**3. A 503 with the code `cmek_key_unreachable` from the Messages API may be retried.**
True. That error is what failing Messages API requests return when the KMS can't be reached, and you can send them again.

**4. A batch in progress has to be resubmitted by hand as soon as the KMS goes down.**
False. The Message Batches API retries the affected requests for you. It stops when the key becomes available or when the batch expires, whichever comes first.

**5. A KMS outage alters data that was stored earlier.**
False. Existing data stays as it was. Once the key stops working, though, Anthropic can't decrypt what the key protects until the KMS is reachable again.

**6. Records produced during the outage are held and encrypted afterward.**
False. A record that Anthropic can't encrypt while the KMS is unreachable isn't kept.